**`resumption` and `server_timeout_minutes` in the Anthropic Ruby SDK**

`resumption` arrived in version 2.25.0 of the Anthropic Ruby SDK, released on 2026-12-22. It is a beta Claude API feature: a caller sends the `resumption-2026-10-08` beta and enables `resumption`, and a response that stopped at a limit can then be continued. That release also added `server_timeout_minutes`, the setting that decides how long the server works on a request.